Connector access for a Claude Enterprise member with custom roles is evaluated in four layers, in a fixed order. First comes the role grant, where each connector or tool is "Always allow," "Always ask," or "Blocked." Second is the combination across all of the member's roles. Third is the organization-wide tool policy under Organization settings > Connectors. Fourth is the member's own setting. Claude Code and Claude Cowork each add a further check.